The Enterprise Admin Console, Anthropic's console for admins who manage Claude Desktop, added Claude Code and Claude for Excel, PowerPoint, Word, and Outlook in beta. Anthropic's changelog announced the addition on November 20, 2026. An admin who already manages Claude Desktop from the console can now manage these further products from the same place.